Claude Science on Anthropic's Enterprise plan comes with SSO (single sign-on), SCIM provisioning, custom roles, usage analytics and the Compliance API. It also gives control over features such as connectors, skills, remote compute, package mirrors and more. Since Claude Science is currently in beta, Anthropic advises that admins review the documentation before rolling it out.